**We're retiring risk detection entirely on self-hosted Claude Managed Agents. Two agents are paused right now. What order do I do things in?**

Deal with those two agents before the server change, since the console can't resume them once the feature is off on the server.

1. To stop the checks, click **More actions** and then **Turn off risk detection** in the console.
2. Resume each paused agent that you want to run again. An administrator clicks **Resume** on the agent's page.
3. In the settings file, set `serve: false` under `risk_detection`, and apply the change.

On Docker Compose, a `CMA_RISK_DETECTION__SERVE` line in `.env` overrides the settings file. Delete that line and follow the Docker Compose restart step.